Timing decides whether the beta Claude Tag API for Claude Enterprise organizations reports a conflict. If another change completes after you read a resource but before you write, no conflict status results. If the resource is altered or removed during your request, the API returns `409` with no error code. The response to that is a fresh read, followed by another attempt when the change is still wanted.